**If my agent read a file in turn one, do I have to paste that file again in turn two?**

Not when both turns belong to the same `ClaudeSDKClient` session in the Python Claude Agent SDK. A later turn can see the tool results of an earlier one, so the source doesn't need re-sending. The April 2026 Claude Cookbook vulnerability detection agent runs its threat model this way for that reason. Its bootstrap turn reads the C source with the `Read` tool and drafts the model, and its interview turn refines the draft with the application owner's answers. Both run inside one client block, where `tm_options` is a `ClaudeAgentOptions` object:

```python
async with ClaudeSDKClient(options=tm_options) as tm_agent:
```